# Design note: change control for prompts in Claude Managed Agents

**Context.** A product manager wants to adjust the routing prompt of a support-ticket agent. While the prompt was part of the codebase, each adjustment needed a pull request, a CI run and a deployment, and so did each revert. Claude Managed Agents holds the system prompt server-side as a series of immutable, numbered versions of one agent, so none of those steps is needed for the prompt to change. Code review used to be the gate, and the team needs a gate in the new arrangement too.

**Decision.** Production callers always pin to an explicit agent version when they create a session, and the pinned number lives in config under change control.

| Action | What changes | Reviewed? |
|---|---|---|
| Create a version with `agents.update` | A new version appears on the server with no traffic | No, anyone can do it |
| Promote a version | The config value that tells production callers which version to pass | Yes, normal review process |
| Roll back | Callers pass the older number, such as `"version": 1`, for the same agent ID | No deploy needed |

**Consequences.** Creating versions stays cheap: v2, v3 or v10 can exist side by side without touching customers. Reviewers still approve prompt changes, but the thing that they approve is a version number in config and not a code diff. After approval, the change is picked up across all runners without a rebuild.

**Tradeoff.** Behavior can now change through an API call and not only through a release, as it can with feature flags and other API-managed config. The design holds only while production callers stay pinned, because a caller that passes the bare agent ID follows the latest version.